At a university research office, staff log in to a grants tool through a login service that starts on one hostname and finishes on another. Sign-in from Claude Desktop fails, and the systems administrator, Olu, finds that `main.log` on a user's device names a rejected referrer host.

This entry appears during sign-in to a managed MCP server when the identity provider (the OAuth service that handles the login) completes sign-in from a host other than the one in its authorization URL. The setting that covers the case is **Additional redirect referrer hosts**. Olu takes the hostname that the identity provider finishes from and adds it to that field on the server's entry. In an MDM or bootstrap configuration, the same setting is the `oauth.additionalRedirectReferrerHosts` key of the server's `managedMcpServers` entry.